Before committing to an architecture, the lead engineer of a wedding-photo editing service wants to know two things: whether she can watch each of several cooperating AI workers separately, and whether that works on Google Cloud, where her company's projects run.

Session threads in Claude Managed Agents give her the separate views. In a multiagent session, each agent works in its own session thread, which can be listed, interrupted and archived. Managed Agents is in beta, under the beta header `managed-agents-2026-04-01`. It is offered in beta on four platforms: the Claude API, Amazon Bedrock, Claude Platform on AWS, and Claude Models on Google Cloud (Anthropic managed). The last one matches her setup. Her design notes should record the header value exactly and mark the dependency as a beta feature on whichever of the four platforms she picks.